A freelance web developer, Camille, added a weather MCP server to Claude Code from a JSON snippet while working on one client's site. The server is her own tool and has nothing to do with that client, so she doesn't want it stored with that project's setup.

The `--scope user` flag on `claude mcp add-json` fits this need. The command adds an MCP server, a connection from Claude Code to an external tool, from a JSON configuration. With the flag, Claude Code adds the server to her user configuration instead of the project-specific one:

```bash
claude mcp add-json weather-api '{"type":"http","url":"https://api.weather.com/mcp","headers":{"Authorization":"Bearer token"}}' --scope user
```

The usual rules still hold: the JSON must be properly escaped in her shell and conform to the MCP server configuration schema. She can check the result with `claude mcp get weather-api`.